`sentry/` is a Claude Managed Agents quickstart that runs a Sentry triage agent on a schedule with no host process. A deployment starts a session on a cron expression. The agent pulls the last 24 hours of issues through Sentry's hosted MCP server, asks Seer for root-cause analysis where it is available, and writes a report ranked by user impact. Setup runs inside Claude Code with Sentry's Agent Plugin. A browser OAuth grant lands in a vault as a refreshable `mcp_oauth` credential, which Anthropic injects on the MCP connection and refreshes, so the sandbox never holds a token.